The Compliance API's artifact endpoints, available on Enterprise plans, perform three operations on artifacts, the interactive web pages that Claude Code publishes from a session to claude.ai. They list the organization's artifacts, download the content of an artifact version, and delete an artifact. They differ from the Compliance API's Activity Feed, which reports who published, shared, or deleted an artifact.